The LeanData MCP serves sales reps as well as admins. Using Claude with the plugin, a rep can get their booking links, check their own availability and look up their meetings. Reps can also reschedule a meeting, cancel one, or request a credit when a meeting was a no-show.